**`academy.enrollments.list` in the Anthropic TypeScript SDK**

`client.beta.organization.academy.enrollments.list({ ...params })` lists an organization's Academy enrollments. The method is in the SDK's beta namespace, nested under `academy` and then `enrollments`, and it takes a params object with no positional ID. It sends GET /v1/organizations/academy/enrollments and returns a `BetaAcademyEnrollmentsPageCursor`.

```ts
// GET /v1/organizations/academy/enrollments -> BetaAcademyEnrollmentsPageCursor
await client.beta.organization.academy.enrollments.list({ ...params });
```